Up to 24 hours is how long traffic to a workspace keeps flowing after your Amazon S3 or Google Cloud Storage bucket stops accepting Anthropic's writes of Sealed Safety Data, meaning prompts, responses, and model reasoning encrypted in Anthropic's format. Refusals become possible after that window: Anthropic might turn requests away. Enterprise Frontier Safeguards (EFS), which is in beta, calls this window the grace period.